**Refused while billing an `application` profile**

A Claude API request can name a linked customer and still get `linked_billing_required`. One cause affects organizations that Anthropic has limited to billing customers, which must charge all model requests to linked user profiles (customer records) under the Linked billing beta of Claude Platform OAuth. For them, an `application` profile can't be billed, and only a `passthrough` profile can. The value to check on the user profile is `access_type`.